Inference hooks check a Claude Enterprise organization's governed requests through its AI security server, but they don't govern model calls made by some features that Anthropic runs for the organization. These include Claude Approvals (beta), with the custom classifiers that repositories define; hosted scans by Claude Security (beta); Code Review (research preview) of GitHub pull requests; and the calls that build smart reports. None of these calls is sent to the endpoint. The organization sees their results but not their transcripts.